# How to Start Using Claude Science in Claude After the Desktop App

This procedure is for researchers who relied on the standalone Claude Science desktop app. That app has closed, and Claude Science is now something you turn on inside Claude, where it supplies tools for scientific research in your chats. Two web addresses cover the transition, and they do different jobs.

**Step 1: See whether Claude Science is already on.** Visit claude.ai/science, which shows whether Claude Science is on for you.

**Step 2: Add it if it is missing.** Turn Claude Science on in Claude. On a Team or Enterprise plan, ask an Owner if you find that you can't add it yourself.

**Step 3: Bring over earlier work.** Visit claude.ai/move-claude-science to add a copy of your work from the old desktop app to Claude. The same page is the place to get answers about moving. Team and Enterprise members may have to wait for an admin to allow this first.

**Step 4: Work in a chat.** Open a chat in Claude on web, desktop, or mobile to use the research tools.

| Goal | Address | On Team and Enterprise plans |
| - | - | - |
| Check whether Claude Science is on | claude.ai/science | Ask an Owner if you can't add it |
| Copy old app work into Claude | claude.ai/move-claude-science | An admin may need to allow it first |

Someone who never used the old desktop app can skip step 3.